An engineer at a video-sharing site built a comment-screening demo on Claude Opus 5. A colleague suggests switching to Claude Opus 4.8, guessing that the earlier version would be cheaper to run across all comments.

That switch would not change the estimate. In Anthropic's content moderation figures for 1 billion posts per month, at 100 characters per post, both models come to $180,500 USD monthly. MTok stands for one million tokens.

| Model | Input (28,600 MTok) | Output (1,500 MTok) | Monthly |
|---|---|---|---|
| Claude Opus 5 | $5.00/MTok = $143,000 | $25.00/MTok = $37,500 | $180,500 |
| Claude Opus 4.8 | $5.00/MTok = $143,000 | $25.00/MTok = $37,500 | $180,500 |
| Claude Haiku 5.5 | $0.10/MTok = $2,860 | $0.50/MTok = $750 | $3,610 |

The saving comes from moving to a smaller model. If cost is the team's concern, Claude Haiku 5.5 is the model to try. All three totals are estimates that actual costs might not match.